**What do I need lined up before I start building a support ticket router on Claude?**

Four things. First, install the Anthropic SDK. Second, get a credential for the Claude API so your code can authenticate. Third, make sure you have access to your existing support ticketing system and actually know how it works; familiarity counts as a prerequisite alongside access. Fourth, pull a sample set of historical support tickets, which you will use for testing the router. Ticket routing here means having Claude classify incoming customer support tickets by intent, urgency and other criteria, so the historical sample gives you real tickets to try the classification on.